A developer who wants to remove built-in controls from a Zoom Meeting SDK web meeting, or to hide its invite URL or passcode, should treat CSS hacks as a last resort, since they are brittle and belong only where nothing supported does the job. The first move is to establish which view is in use, Client View or Component View. The Meeting SDK troubleshooting guide in the partner-built Zoom plugin for Claude then favors supported settings, and its example for Component View is `customize.meetingInfo`.